The final listing should have been empty, yet a museum's IT engineer still sees pods from an installation attempt that failed. She has already removed the Secrets of the breached link to the collections database and wants the leftovers gone too.

On a Helm install of a compromised MCP tunnel in Claude Enterprise, a failed setup Job or its pods can remain after the Secrets are deleted. One command removes the Job together with its objects by selecting on the name `mcp-tunnel-setup`:

```bash
kubectl delete job,sa,role,rolebinding,netpol -n mcp-tunnel \
  --field-selector metadata.name=mcp-tunnel-setup
```

If the museum deploys with Argo CD and an object stays after that, remove the object's `argocd.argoproj.io/hook-finalizer` finalizer, for example with `kubectl edit`. For an install that doesn't use the name `mcp-tunnel`, substitute its own name in the command.